Every supplier that a florist wholesaler orders from has a web storefront, and none of the work touches any other program. The developer already runs automated browsers on the company's servers and would rather not stand up a full virtual desktop so that Claude can check stock.

The browser use tool fits this job. It launched on August 19, 2026 as `browser_toolset_20260801`, a client toolset for driving a browser that the developer's own application hosts. The wholesaler therefore supplies the browser. The toolset worked inside a browser viewport rather than a whole desktop, which matches tasks that stay on web pages.

At launch it was available on the Claude API for Claude Fable 5, Claude Mythos 5, Claude Opus 5, Claude Sonnet 5, and Claude Opus 4.8. Google Cloud followed on August 20, 2026 for the same models.